A backend service that classifies incoming support tickets runs month after month. Its developer has been pasting fresh credentials into configuration by hand and wants lasting access to Claude in Amazon Bedrock (`bedrock-mantle`) that the security team will approve.

The recommended answer is a Bedrock service role with AWS-managed keys. Of the three supported authentication paths, the others being IAM assumed roles and bearer tokens, it is the one meant for the most secure, long-lived access.

Setup is split between two people. First, an AWS administrator provisions the service role and gives the developer the `iam:PassRole` permission on that role's ARN, its AWS resource identifier. Then the developer passes the role, and when the ticket service calls the API, Bedrock assumes the service role on the developer's behalf. Amazon's Bedrock documentation explains how to associate the role with requests: `https://docs.aws.amazon.com/bedrock/latest/userguide/bedrock-mantle.html`.